**Smallest change to stop the `ValueError` on a big `max_tokens`?**

*Non-streaming `messages.create()`, Python, Claude API. I need the high limit. Options?*

Stream the request. The SDK raises that `ValueError` for non-streaming calls it estimates will exceed about 10 minutes, since idle connections drop. Either streaming form clears it: add `stream=True` to `messages.create()`, which returns raw events with no final message assembled, or switch to `messages.stream()`, the recommended helper. The helper is the easier swap when your code expects one complete message:

```python
with client.messages.stream(
    model="claude-opus-5-6",
    max_tokens=64000,
    messages=[{"role": "user", "content": "Write a story"}]
) as stream:
    message = stream.get_final_message()
```

If the call has to remain non-streaming, explicitly override `timeout`, which suppresses the guard.